**Who can view conversations shared to help improve Claude?**

Only a small number of people, those involved in model training, have access to the chats and coding sessions that a user permits Anthropic to use for improving Claude. This answer holds for consumer accounts, meaning Claude Free, Claude Pro and Claude Max, and for Claude Code sessions under those accounts. The restriction is Anthropic's access limit on model improvement data, one layer among several privacy protections.